`kid`, the key ID in the header of a Claude Platform OAuth (beta) client assertion, must name a key in the developer's JWKS (JSON Web Key Set). When the named key declares an `alg`, that value has to be the algorithm that actually signed the assertion. The requirement extends to the JWKS itself: every signing key needs its own `kid`, since a single key lacking one makes the entire set unusable.